A real estate listings company already keeps credentials for its CRM's MCP server in vaults. It now adds an unattended lead-sorting agent that should act as itself, and the developer asks whether the new credential gets special priority over existing ones for the same server.

The new credential has type `wag` and enables workload authorization grants, a Claude Managed Agents feature in beta and available by request. No separate matching logic applies to it. When another credential matches the same server, a `wag` credential is treated under the same rules as other MCP credentials. That holds for duplicates inside one vault, and for matches spread across several vaults that a session references.

The developer can apply the rules already in use for the company's other MCP credentials. A session uses one credential for each server URL, and vaults are referenced at session creation.